**Two starting points for a move to `claude-opus-5-6`**

The model that a prompt was written for determines the first step. Prompts in use on Claude Opus 5.5 carry forward unchanged, and an edit is warranted only after a documented Claude Opus 5.6 behavior shows up in the application, for example replies that exceed a word limit. Prompts dating from an older model take a longer path, which begins with the Claude Opus 5.5 prompting guide. The behaviors that justify later edits are listed in the Claude Opus 5.6 prompting guide.